"Holds" is the first outcome in the Decide stage of step 4 of Anthropic's single-agent-loop-kit skill, the step that replaces a subagent's handoff with a tool call from the main agent. When the subagent-as-tool variant holds on the eval, the recommendation is to keep it. Cleanup waits for the person's agreement and is narrow: only what the old handoff alone used is deleted. Anything the new tool or another subagent still runs on stays in place.